Per-domain launch gating is how Anthropic's data team controls the rollout of its Claude-based analytics agent, according to its June 3, 2026 article. A domain owner cannot announce the agent to their stakeholders until that domain's slice of the offline eval set clears a threshold. The team initially used ~90%. The effect is that fixes to reference docs, the curated files describing a domain's tables, happen before users encounter the failures.